**So that Anthropic can verify Google-signed tokens, am I supposed to download Google's signing keys and paste them in somewhere? This is for Workload Identity Federation with the Claude API.**

You don't need to handle any keys. Google publishes its OpenID Connect (OIDC) discovery document publicly, so you set the federation issuer's `jwks` setting to discovery mode and Anthropic validates Google's identity tokens through standard OIDC discovery. The issuer definition is:

```json
{
  "name": "gcp",
  "issuer_url": "https://accounts.google.com",
  "jwks": { "type": "discovery" }
}
```

The `issuer_url` is the same value that appears in the `iss` claim of the tokens that the Google Cloud metadata server returns. Enter these values in the Claude Console's Workload identity wizard or send them to the Admin API.